A newly reported suspected adverse reaction has to be weighed against what came before it. The sponsor analyzes its significance in light of previous, similar reports or any other relevant information, and identifies every earlier Investigational New Drug (IND) safety report sent to FDA about a similar reaction. Both steps are mandatory in each IND safety report under 21 CFR 312.32(c)(1), which appears in Section 8.3.6 of the FDA clinical protocol template in Anthropic's clinical-trial-protocol skill.